**I skimmed the tool list for PDF.net in Claude and assumed there's a single tool for the editor. Is it just the one?**

There are several. The PDF.net plugin for Claude, which connects pdf.net to Claude for editing, generating and organizing PDFs, includes four editor-related tools among the 20 it provides: `open_pdf_document_editor`, `describe_editor_pages`, `apply_editor_command` and `open_in_web_editor`. The plugin's marketplace listing gives these tools by name and describes the editing feature in general terms: PDFs are edited in place, for example by changing text, fixing dates or filling forms, with no conversion to Word and back.